Key, then value, then a flag that names the target: that is how a profile edit reads in `ant`, the CLI for the Claude API, where a profile is a stored, named sign-in. Recording workspace `wrkspc_01...` on a profile called `other-ws` looks like this:

```bash
ant profile set workspace_id wrkspc_01... --profile other-ws
```

Only the profile name needs a flag, `--profile`, while the key and value follow `ant profile set` directly. A token that `other-ws` obtained before this edit stays with its earlier workspace, because the command touches the config alone.